When a workspace membership has been removed through the Claude API, the HTTP 200 reply carries a user ID, a workspace ID and an object type. The two IDs arrive as strings in `user_id` and `workspace_id`, and the object type arrives in `type`:

```json
{"type": "workspace_member_deleted", "user_id": "user_01WxYzAbCdEfGhJkMnPqRsTu", "workspace_id": "wrkspc_01AbCdEfGhJkLmNpQrStUvWx"}
```

This three-field object is the success response of the Delete Workspace Member endpoint.